To work on a cease-and-desist letter, Claude needs to know how the practice enforces, where its rights are registered, which header to apply and whether a lawyer is at the keyboard. Those answers sit under four headings of one file: `## Enforcement posture`, `## IP practice profile`, `## Outputs` and `## Who's using this`. The first also holds the approval matrix and automatic escalations, and the second lists outside counsel. The file is the practice profile, `~/.claude/plugins/config/claude-for-legal/ip-legal/CLAUDE.md`, which the `cease-desist` skill of the ip-legal plugin (in Anthropic's claude-for-legal repository) loads as context.